An advisor model id, or an agent's id together with its version number, is what a Terraform user finds when inspecting a coordinator's list of agents through the Anthropic provider's `anthropic_beta_agents` data source. The model id is a String named `model` inside `advisor`. The id (String) and version (Number) belong to `agent`. Both `advisor` and `agent` are read-only, and they are the two attributes in the nested schema for `items.multiagent.coordinator.agents`:

```text
items.multiagent.coordinator.agents.advisor.model
items.multiagent.coordinator.agents.agent.id
items.multiagent.coordinator.agents.agent.version
```